Two things decide how many tokens a Claude Desktop session believes it has when requests go through an LLM gateway: the ID of the model and the model picker entry that the user chose. The provider's real limit isn't one of the inputs, because the session has no way to read it through the gateway. The resulting figure is the context window that the session assumes.